**An AWS setup that came with a workspace ID**

A developer building a podcast show-notes generator in TypeScript is told that the company uses Claude Platform on AWS, and is handed a workspace ID. He installs the Bedrock package because it sounds like the Amazon option, then wonders where the ID belongs.

Claude Platform on AWS has its own package and client in the Anthropic TypeScript SDK:

```bash
npm install @anthropic-ai/aws-sdk
```

This package provides the `AnthropicAws` client, which is available in beta. The workspace ID can reach the client in either of two ways. He can pass it as `workspaceId` to the `AnthropicAws` constructor, or he can set the `ANTHROPIC_AWS_WORKSPACE_ID` environment variable where the generator runs.

The package he tried first, `@anthropic-ai/bedrock-sdk`, serves Amazon Bedrock and supplies different clients, `AnthropicBedrockMantle` and `AnthropicBedrock`.